**Q: Vertex + Anthropic Python SDK. Which versions for global, US multi-region, EU?**

The Anthropic Python SDK added these three Vertex location options in three separate releases:

- **Global region endpoint:** version 0.56.0, released on 2025-07-01.
- **US multi-region endpoint:** version 0.89.0, released on 2026-04-03.
- **EU region:** version 0.94.0, released on 2026-04-10.

The global endpoint came about nine months before the other two, which arrived a week apart in April 2026. A project on version 0.89.0 has the global and US multi-region endpoints but not the EU region addition. Version 0.94.0 is the first release of the Python SDK that includes all three.